An IT lead at a retail chain licenses an inventory-forecasting assistant from a software company that builds on Claude. She has been asked to create a storage bucket in her own AWS account, and she wonders who verifies it and what the vendor needs from her.

Under Enterprise Frontier Safeguards (EFS), when another company supplies the `OrganizationId` (the Anthropic organization ID in the CloudFormation template), that company registers the bucket and tests the setup. The handoff has three parts:

1. Before deploying, she sends the vendor her AWS account ID, the bucket name and the AWS region.
2. She deploys the stack, including her `UserProfileId`, which the vendor has.
3. She tells the vendor the deploy is finished, and the vendor presses **Test setup**.

Wherever the template's instructions mention the Claude Console or say to contact Anthropic, she turns to the vendor instead.